A game studio prototyped its player-support assistant on the Claude API with `claude-opus-5-6`, which often fetches match history and server status in a single reply. The publisher prefers hosting through a cloud vendor, and the studio wonders whether it must rewrite the assistant around one lookup per turn.

The capability is parallel tool use, where one response can contain several `tool_use` blocks. It is stable on each of these platforms:

- Claude API
- Amazon Bedrock
- Amazon Bedrock (bedrock-runtime)
- Claude Platform on AWS
- Claude Models on Google Cloud (Anthropic managed)
- Claude Models on Google Cloud (Google managed)
- Microsoft Foundry

Parallel tool use is therefore no reason to prefer one of these over another. The studio's handler keeps returning one `tool_result` per call, matched by `tool_use_id`, in a single user message.